A warehouse-robotics developer serves skills from his team's connector and has given them names that reveal an unannounced product. Colleagues click the option that stops Claude from asking each time. He wonders which key holds those names.

Once an owner turns on skills from connectors in a Claude Enterprise organization with a customer-managed encryption key (CMEK), two kinds of data sit under Anthropic's key. The first is the cached skill list that Anthropic keeps for each connector. It contains every skill's frontmatter, such as name and description, plus the paths, sizes and hashes of the skill's files. The second is the saved approval created when a user selects **Always allow** to let Claude load a skill, stored with the connector's ID and the skill's name and version.

He can keep the codename out of frontmatter and file paths.